**Q: We're rolling out Claude Desktop on 3P and some plugins bring their own remote MCP servers. How do I control which ones people can actually connect to?**

Use one of two settings: `allowedPluginMcpServers` or `deniedPluginMcpServers`. In Claude Desktop on 3P (third-party), a plugin can declare remote MCP servers in its `.mcp.json` file, and the app shows each one as a connector. With these lists, an administrator decides which of those plugin servers sessions connect to. A server that the lists keep out is also closed to sign-in, so users can't sign in to it. The lists match each server's own `url`, and blocking a server doesn't revoke sign-ins that users made earlier.